Someone at your organization who needs to read a prompt and its response under Enterprise Frontier Safeguards (EFS, in beta) uses the readable copy made for that purpose, called a Transcript. A second kind of data is unreadable to your team despite living in your own bucket, because it is encrypted in Anthropic's format. It holds prompts, responses, and also model reasoning, and its name is Sealed Safety Data.